After a teammate archived a Claude workspace, a storage engineer named Arjun saw writes to the company's connected bucket stop. He wants to know why, and whether the existing files are about to vanish.

The Claude API's Compliance API activity feed can explain this through `org_external_storage_draining`. External Storage is a bucket an organization owns and has registered. It begins draining when the workspace update or archive that detached it leaves no workspace using it.

```http
GET /v1/compliance/activities?activity_types[]=org_external_storage_draining
```

If a result's `external_storage_id` matches his bucket's External Storage, Arjun has both answers. Once the detach takes effect, no new data goes to the bucket, which accounts for the silence. The data already in the bucket is kept until it expires. Deletion of the External Storage is a different activity type, `org_external_storage_deleted`.